Reviewing a teammate's script, Kenji sees that it sets up a recurring agent job by giving only the agent's ID and type. He wants to know which revision of the agent the job ended up attached to.

The answer is in the response. In Anthropic's sample call to the Create Deployment endpoint of Claude Managed Agents (beta), `POST /v1/deployments`, the request passes the agent as an object with no version:

```json
"agent": {"id": "agent_011CZkYpogX7uDKUyvBTophP", "type": "agent"}
```

The 200 response returns the same agent with a resolved version number added:

```json
"agent": {"id": "agent_011CZkYpogX7uDKUyvBTophP", "type": "agent", "version": 1}
```

Kenji can log `agent.version` from the returned deployment. To choose a revision himself, he can send the object with both `id` and `version`. A plain agent ID string is also accepted and pins the latest version. In each form the agent must exist and not be archived.